**I'm looking through the Interior Design AI plugin for Claude and see `room-plan-composition-megascenes`. My guess is that it's for when someone wants a completed overhead plan, and that they get a link back. Have I read that correctly?**

You have. `room-plan-composition-megascenes` is the skill included in the Interior Design AI plugin, and its description reads: "Use when the person wants a finished top-down room plan: create the finished file with MegaScenes and give them its file link." So the condition for using it is a request for a finished room plan seen from above. Claude is then told to do two things: make the finished file with MegaScenes, and hand the person the link to that file.